A coding agent on the Claude API that must run shell commands and edit files could define custom tools for those jobs, but Claude has already been trained on published signatures for them. Using those trained-in schemas makes the calls reliable, and the same applies to desktop and browser control. Anthropic supplies only the schema here, so the application still executes every operation. These are the Anthropic-schema client tools, among them `bash`, `text_editor`, `computer` and `browser`.